**How do I tell hand-started runs apart from cron runs in the history? And do both kinds show up on webhooks?**

Read `trigger_context.type` on the deployment run, the record that Claude Managed Agents (beta) writes for each trigger attempt of a scheduled deployment. A run started through `client.beta.deployments.run(id)` has `trigger_context.type: "manual"`, while a cron firing has `"schedule"`.

Webhooks treat the two differently. The `deployment_run.*` events report started, succeeded and failed outcomes for scheduled runs only, and a manual run emits none of them. An audit built purely on those webhooks will therefore miss every manual run. List the records to see both kinds, as in this Python SDK loop:

```python
for run in client.beta.deployment_runs.list(deployment_id=deployment.id):
    print(run.created_at, run.session_id or run.error.type)
```